A tutoring chatbot for high school math, built in Ruby, opens sessions with a handful of well-known numbers. Its code digs JSON out of Claude's text reply and then builds objects from the hash, one key at a time.

Structured outputs, stable on the Claude API and supported by Claude Opus 5.6 (`claude-opus-5-6`), shortens this. The Claude Ruby SDK accepts an `Anthropic::BaseModel` subclass as the `format` inside `output_config` and exposes the typed result as `parsed_output`:

```ruby
class FamousNumber < Anthropic::BaseModel
  required :value, Float
  optional :reason, String
end

class Output < Anthropic::BaseModel
  required :numbers, Anthropic::ArrayOf[FamousNumber]
end

message = client.messages.create(
  model: Anthropic::Model::CLAUDE_OPUS_5_6,
  max_tokens: 1024,
  messages: [{ role: "user", content: "give me some famous numbers" }],
  output_config: { format: Output }
)

message.parsed_output
```

The class itself is what gets passed as the format. The final line returns an `Output` instance whose `numbers` field holds `FamousNumber` objects, so the hand-written conversion step can be deleted.